`strictPluginOnlyCustomization` is a Claude Desktop managed configuration key that blocks MCP (Model Context Protocol) servers from users' and repositories' Claude Code files. It was added in v19.56994.1 (2026-12-22), a release entry that also covered 19.56994.0, which some computers got first. The key has the type `enum[]`. That name is the MDM key for plist or registry deployment. For local-file or bootstrap remote configuration, the JSON form sits under `workspace`:

```json
{
  "workspace": {
    "strictPluginOnlyCustomization": ["mcp"]
  }
}
```